**My Python chat loop crashes on `None` when I print the cache miss reason. What should it look like?**

With cache diagnostics on the Claude API, both `response.diagnostics` and its `cache_miss_reason` can be `None`, so check both before reading `.type`. In the Python SDK, start `prev_id` at `None`, append the user message, and make the call. Afterwards, append the assistant's `response.content` to the history and update `prev_id` so that the next turn is compared with this one.

```python
client = anthropic.Anthropic()
SYSTEM = "You review contracts. <document>...</document>"
messages = []
prev_id = None

for text in ["List the parties.", "List the deadlines."]:
    messages.append({"role": "user", "content": text})
    response = client.beta.messages.create(
        model="claude-opus-5-6",
        max_tokens=1024,
        cache_control={"type": "ephemeral"},
        system=SYSTEM,
        messages=messages,
        diagnostics={"previous_message_id": prev_id},
    )
    if (
        response.diagnostics is not None
        and response.diagnostics.cache_miss_reason is not None
    ):
        print(response.diagnostics.cache_miss_reason.type)
    messages.append({"role": "assistant", "content": response.content})
    prev_id = response.id
```